A visitor at a museum kiosk asks the guide to order a taxi. The guide has functions for exhibits, tours and the café, and nothing for transport. Its developer wants to log such gaps to decide what to build next, and has wrapped the call in a handler that waits for a failure. The handler never fires.

In the Claude API's tool search tool, where Claude searches a catalog of deferred tools, a search with no matches counts as a normal outcome. It returns a `tool_search_tool_search_result` whose `tool_references` array is empty:

```json
{
  "type": "tool_search_tool_result",
  "tool_use_id": "srvtoolu_01ABC123",
  "content": {
    "type": "tool_search_tool_search_result",
    "tool_references": []
  }
}
```

To record gaps, check for an empty array and log the `input` of the matching `server_tool_use` block, which holds `pattern` for the regex variant or `query` for BM25. Keep both blocks in the message history as they are.